**Got `grant_required` back from the create-workspace call. Is that a real code for this endpoint, and what other 400s like it should I expect?**

Yes, `grant_required` is one of the HTTP 400 codes that the Claude API's beta Create Workspace endpoint (`POST /v1/organizations/workspaces`) can place in `error.details.error_code`. These codes also come with status 400:

- `access_transparency_required`
- `baa_confirmation_required`
- `external_key_validation_failed`
- `external_key_validation_timed_out`
- `key_profile_mismatch`
- `organization_not_eligible`
- `storage_profile_mismatch`
- `user_profile_not_found`
- `workspace_policy_violation`

That list isn't the whole set. The endpoint has further 400 codes about human review and External Storage, such as `approval_required` and `storage_not_attachable`, plus a few codes with status 403, 409 or 503.